Hana leads the integrations team at a design-tools company. Before her engineers build a server to connect their product to Claude, she wants to know which protocol version to target and which add-ons to that protocol Claude will work with. A wrong guess would mean redoing the plan.

Anthropic's changelog entry on the Claude directory submission portal states it in one line: "Claude supports MCP 2.0, with the MCP Apps and Enterprise Managed Auth extensions." The version is MCP 2.0, and two extensions are named, MCP Apps and Enterprise Managed Auth. This matters to her team because the portal's two submission routes both involve MCP: a developer on a paid Claude plan can point the portal at a remote MCP server, or submit a GitHub repo that bundles MCP servers and skills.